If an MCP server requires authentication, leave the credentials out of the agent definition in Claude Managed Agents (beta header `managed-agents-2026-04-01`). A declaration such as `{ "type": "url", "name": "my-tools", "url": "https://my-mcp-server.example.com/sse" }` in `mcp_servers` is all the agent says about the server's connection. The place that keeps the credentials is a vault, and session creation is the moment it gets attached, through `vault_ids`. Over raw HTTP, the `POST /v1/sessions` body reads:

```json
{
  "agent": "agent_abc123",
  "environment_id": "env_abc123",
  "async_tools": { "type": "enabled" },
  "vault_ids": ["vlt_abc123"]
}
```